**Q: Our #help-requests channel is a mess of repeats and misdirected asks. Do we have to integrate a ticketing tool before Claude can help sort it?**

No integration is required for this one. Request triage with Claude Tag works on Slack content alone. You use an intake channel, the place where people post their requests, and Claude replies to the ones it can answer, points out duplicates, and routes whatever remains. That sets triage apart from uses such as fixing bugs, which needs GitHub, or answering data questions, which needs a data warehouse connection. Claude Tag runs on Team and Enterprise plans, and Claude has to be in that channel.